**Mod failures in Claude Code**

A Claude Code mod is the part of a plugin that can add a command, a drawing, or a change in behavior through a hooks module. If that module fails, or if one of the mod's hooks fails, Claude Code skips the failing piece and the session keeps running. As a result, a broken mod can look exactly like a mod that does nothing. Troubleshooting starts with what Claude Code read from the mod and where it reported the problem.